**Getting an alert from Claude Code in Warp or the VS Code terminal**

Warp and the VS Code integrated terminal are examples of terminals that get no desktop notification from Claude Code. People using them have two ways to learn that Claude needs attention. One is a settings change: give `preferredNotifChannel` the value `"terminal_bell"` so a bell character is sent. The other plays a sound or executes a command of your choosing, regardless of terminal, and is called a Notification hook. Because hooks run alongside Claude Code's built-in notification, adding one leaves the built-in alert in place.